**Invisible Modifications in Social Studies Differentiation**

Anthropic's `k12-lesson-differentiation` skill, published in the GitHub repository anthropics/k12-teacher-skills, adapts an existing lesson into tiered versions for students below, at and above grade level. Its social studies reference file, `references/social_studies.md`, sets eight rules, and the sixth, R6, is titled "Invisible modifications." R6 tells Claude to hold three things constant across the tiers wherever that is pedagogically possible: the essential question, the source context and the core task. Only the supports are meant to differ.

The rule lists what may vary. Tiers can receive texts of different reading complexity, different scaffolds on the worksheet, different optional supports from the teacher during conferring, and a different extension or reflection prompt. It also lists what should stay fixed: the essential question under investigation, the historical, geographic or civic phenomenon being studied, and the type of disciplinary thinking required. Below-level students in particular must not be handed a downgraded kind of thinking.

Primary sources follow the same logic. By default every tier works with the same primary source or sources. The Below tier may get a version of adjusted complexity, such as an annotated excerpt in place of the full document, but only if the core analytical task is fully preserved.

R6 also governs how supports disappear within a worksheet. When a scaffold is printed on Task 1 and missing from Task 3, Claude is told to let the absence pass in silence, with no label, aside or comment. Two phrasings are given as examples of what to avoid: "(No annotation frame this time)" and "Try it without the organizer". Students meet the later task on its own terms.